A linguistics lecturer signed up for Claude last year with her university email. Her institution has now launched a sponsored plan, and she wants her earlier conversations about a grant proposal to be available in the new account.

When she logs in, she can select between her previous account and the new university-sponsored Claude for Education account. Data can't be migrated between the two, so the old conversations will not move across.

A manual route exists. She can export data from her existing account and then upload the conversation data, which is in JSON format, to the new Claude for Education account. In practice she chooses the previous account at login, runs the export, logs in again to the university-sponsored account and uploads the JSON conversation data there.